A developer is building a recipe-planning app in which Claude calls a tool to save a week of meals to a shopping list. Short plans work, but on long ones the response ends abruptly, partway through the tool call.

The place to look is the `stop_reason` field of the Claude Messages API response, which says why generation ended. A value of `max_tokens` means that the output reached the limit set by the request's `max_tokens` parameter and was cut off there.

When this happens during tool use, retry the request with a higher `max_tokens` value. If the meal planner sent `max_tokens=1024` through the Python SDK, it sends the same request again with a larger number. A response in which Claude is asking the app to run a tool carries the stop reason `tool_use`.